A general counsel at a private company suspects that some of his saved preferences are out of date, but he cannot recall what he entered during setup or which settings can be changed.

He does not need to remember them. The `/corporate-legal:customize` skill, part of the corporate-legal plugin in Anthropic's claude-for-legal repository, instructs Claude to list the practice profile as a grouped map before asking what he wants to change, with a one-line summary of each current value. There are ten groups: Company / who you are, Active modules, Risk posture, People, M&A module, Board & Secretary module, Public Company module, Entity Management module, Workflow, and Integrations. Claude then asks, "What would you like to adjust? Pick a section, or describe the change in your own words."